**Repeating run-and-fix rounds until a stop condition**

A failing type check often needs several passes of running the checker and repairing what it reports. Claude Code can repeat those passes for you and end the loop on success or once progress stalls. State both stop conditions in your request:

```text
use a workflow to run tsc --noEmit and keep fixing the reported errors until the type check passes or two rounds in a row make no progress
```

Claude writes and runs a dynamic workflow (a script that coordinates subagents) from this prompt, following the "keep fixing until a check passes" pattern.